# Troubleshooting: Claude Code asks users to approve an environment variable

**Symptom.** After an Owner edits server-managed settings (centrally delivered Claude Code configuration on Claude for Teams and Claude for Enterprise), some developers see a security approval dialog. Claude Code exits if they reject it.

**Who sees it.** Interactive sessions that fetch settings with an API key, `CLAUDE_CODE_OAUTH_TOKEN` or a Claude apps gateway sign-in ask for approval. Claude Code v2.1.315 or later can skip the dialog for a Team or Enterprise claude.ai login saved by `/login` or `claude auth login`, provided the organization passes the machine's `forceLoginOrgUUID` check or, on v2.1.337 or later when that is unset, its `allowedAdminConsoleOrgUUIDs` check.

**Find the cause.** Read the dialog first, because it names every variable awaiting approval. Then match the name:

1. *A proxy or base-URL variable, `OTEL_EXPORTER_OTLP_ENDPOINT` or `CLAUDE_CODE_DISABLE_1M_CONTEXT`.* These prompt whenever they are non-empty, so swapping one non-empty value for another won't help.
2. *`ANTHROPIC_CUSTOM_HEADERS` with a sensitive header.* Lines that name a credential, choose an org or tenant, override routing or the host, or alter API behavior need approval. `Authorization`, `X-Api-Key`, `Host`, `anthropic-beta` and `X-Amzn-Bedrock-*` are examples. A tagging header like `Accept-Language` is not the culprit.
3. *`ANTHROPIC_CUSTOM_HEADERS` with a harmless-looking name.* Claude Code inspects the words within a header name. `X-Client-Version` is flagged since it includes `client` and `version`.
4. *A malformed header line.* An invalid HTTP header token as the name, or a character in the value that an HTTP header can't carry, also triggers approval.

**If it started after an upgrade.** Before v2.1.251, Claude Code applied every delivered `ANTHROPIC_CUSTOM_HEADERS` value with no approval, so an unchanged header setting can begin prompting on newer versions.